The project-artifact skill, in the anthropics/claude-plugins-official repository, fills the done rows of a software project's status page from recently merged pull requests. It fetches them with `gh pr list` and these options:

```bash
--state merged --json number,title,url,mergedAt --limit 40
```

The skill groups PRs into numbered stages. Once every PR in a stage has merged, the stage collapses into a single summary row reading "N PRs, all merged" instead of listing each PR.